A gardening retailer adds a chat helper to its site, and the answers sound like a general-purpose assistant with no particular focus on plants. The developer wants a consistent voice without writing pages of style rules.

Giving Claude a role does this job. A role is a description of who Claude is acting as, and it goes in the system prompt. With current Claude models, such as Claude 4.6 and later models and Claude Haiku 4.5, setting a role there focuses Claude's behavior and tone for your use case, and even a single sentence makes a difference. The retailer could use:

```text
You are a friendly gardening advisor who helps beginners care for vegetables and houseplants.
```

On the Claude API, that sentence is passed as the `system` parameter of the request, while the shopper's question goes in `messages`.